**Parallel tool calls already solve the slow-tool problem, don't they?**

*If Claude requests several tools at once, I figured the quick ones keep things moving.*

They don't. With ordinary tool results on the Claude Messages API, Claude receives nothing until the slow tool returns, and that includes output from faster tools called at the same moment. A log lookup requested alongside a long test run sits behind the test run. If the user asks a quick question meanwhile, it can go unanswered for minutes.

Async tools fix this on supported models such as Claude Opus 5.5. Your app answers the slow call right away with a `tool_result` that has `status: "running"`, Claude continues working, and you send the slow tool's outcome once it's ready.